**Briefing: unreleased changes to the partner-built Zoom plugin**

*Subject.* The Zoom plugin in anthropics/knowledge-work-plugins is a partner-built Claude plugin that helps plan, build and debug Zoom integrations. Its `CHANGELOG.md` states that it documents all notable changes to the plugin. The changes summarized here appear under "Unreleased", a heading that carries no version number or date.

*Structure.* According to the changelog, the repository was brought into line with the current Claude plugin structure, organized around `.claude-plugin/plugin.json`, the `skills/` directory and `.mcp.json`. The README identifies the first of these as the plugin manifest and the last as the file where the bundled Zoom MCP connectors are defined.

*Bundled servers.* One server configuration went in and one server came out. The changelog says the main Zoom MCP server configuration was bundled in `.mcp.json`, while the Whiteboard MCP server was taken out of the bundled plugin surface.

*Documentation and metadata.* Three changes affect descriptive text. Claude-facing documentation covering installation and connectors was added. Skill metadata was tightened. Wording aimed at maintainers was reduced in the docs that users read. The changelog puts the last two in a single line: "tightened skill metadata and reduced maintainer-facing wording in user-facing docs".

*Point to note.* The README's installation steps still list an export for `ZOOM_WHITEBOARD_MCP_ACCESS_TOKEN` among the bearer tokens for the bundled MCP servers, even though the changelog records the removal of the Whiteboard MCP server from the bundle.